# Design note: a report of newest Plugin versions

**Goal.** Produce a table with one row for each known Plugin, showing its newest version, its contents, its creator and its scan result. The data comes from the Claude API's Get Plugin Version endpoint in the Plugins API. That API is open to Claude Enterprise organizations only, and closed to Claude Platform (Claude Console) organizations and to organizations with HIPAA readiness enabled.

**Request.** For each `plugin_`-prefixed ID, the job calls `GET /v1/organizations/plugins/{plugin_id}/versions/latest`. The word `latest` stands in for a `pluginver_` ID and returns the newest version.

**Columns.** These mappings follow the endpoint's example response:

| Column | Response field | Example value |
|---|---|---|
| Component name | `components[].name` | `review-pr` |
| Component kind | `components[].type` | `"skill"` |
| Creator kind | `created_by.type` | `"user_actor"` |
| Creator email | `created_by.email_address` | `user@example.com` |
| Scan status | `content_scan.status` | `"completed"` |
| Scan assessment | `content_scan.assessment` | `"warn"` |
| Scan reason | `content_scan.reason` | `"credential_exposure"` |

Because `components` is an array, the report joins its entries into one cell. Each entry also has a `description`, and `created_by` also has a `user_id`.

**Request budget.** The endpoint allows 300 requests per minute, counted against the organization in which the key was created. A key without its own organization is counted against the parent organization. This ceiling is shared with every other Plugins API `GET` request and with validation requests, so the job stays well under 300 calls per minute to leave room for other callers.